After discovering that their Azure tenant hands out older-format tokens, the maintainers of a code review bot fear they must redo all of their Claude access configuration, which was planned around the newer format.

Most of it can stay. In Workload Identity Federation, which trades a Microsoft Entra token for an Anthropic access token, the `oid`, `sub` and `tid` claims carry the same values in v1.0 and v2.0 tokens. A federation rule's matches on the object ID, subject and tenant ID need no edits.

Only four things change for v1.0:

1. The issuer URL becomes `https://sts.windows.net/<TENANT_ID>/`.
2. The **Connect workload** wizard's **Token issuer** selection is **v1 (sts.windows.net)**.
3. The audience is the identifier URI passed as `resource`, such as `api://<APP_ID>`.
4. The client ID is in `appid` rather than `azp`.